Dynamic filtering, a capability of the Claude API's server-side web tools, runs through code execution. A response can therefore include a `container` (the code execution sandbox) even when no explicit code execution is involved. In a manual loop, where your code sends every request, treat that container like any other: remember the last `container.id` and pass it as `container` on all later requests. Leaving it out makes a turn resumed after `stop_reason: "pause_turn"` run in a new container, without the files written before the pause.